A freelance developer has been planning to write his own plumbing for delegation: start a second conversation, give it separate instructions, wait for it to finish and paste the result back into the first. The Claude Agent SDK for Python already does this for sub-agents, the worker agents defined with `AgentDefinition`.

The main agent delegates by calling the `Task` tool:

```python
Task(subagent_type="researcher", prompt="...")
```

On that call, the SDK starts a completely isolated conversation using the researcher's system prompt. The researcher works with its own tool allowlist and its own model, and it runs to completion. Only its final answer returns to the main agent. The freelancer's part is to register the researcher in the `agents` option of `ClaudeAgentOptions` and put `"Task"` in `allowed_tools`; the call itself comes from the main agent.